A supplier has threatened to sue, and Priya, the only litigation lawyer at a mid-sized manufacturer, needs a written instruction telling colleagues to stop deleting related emails and files. She also wants a record that it went out and a reminder to revisit it later.

That instruction is a legal hold, and the `legal-hold` skill handles it. The skill, invoked as `/legal-hold`, belongs to the Litigation Counsel plugin (`litigation-legal`) in Anthropic's GitHub repository anthropics/claude-for-legal. It issues, refreshes, releases or reports on holds. For Priya it drafts the hold notice as a .docx, updates the `legal_hold` fields in the matter log `_log.yaml`, and calendars the next refresh. Requests such as "issue a hold", "refresh hold" or "release hold", or a request for a portfolio-wide hold status report, are what the skill is meant for. Like all of the plugin's output, the notice is a draft for attorney review.